Marta runs operations at a logistics firm, and part of her week goes to onboarding. New hires using the company's Claude Enterprise account used to ask her the same thing: which of the two modes should they open, the conversational one or the other? She is rewriting her onboarding notes and wants to know whether that question still needs an answer.

For members who have unified Claude, it does not. Unified Claude brings chat and Claude Cowork together, so members no longer choose between the two. This holds on web, desktop, and mobile, which means Marta does not need separate instructions on picking a mode for staff on laptops and staff on phones. Before deleting the paragraph, she should confirm that her organization has unified Claude, since Anthropic made it the default only for eligible existing Enterprise organizations whose admins had not turned it on or off.